A developer browsing Anthropic's claude-cookbooks repository on GitHub opens the cost_optimization folder and finds a long insurance document marked for internal use. She wonders whether a real company's rules ended up there, and whether its dollar figures can be relied on.

The file, cost_optimization/assets/policy_manual.md, is sample data. It is an internal "Auto Claims Adjudication Manual" for Acme Insurance, a made-up insurer, so its company rules and limits are invented. Section 6 holds an authority and approval matrix for claims roles, running from Adjuster I up to a Large Loss Committee, plus escalation rules and reserve rules. Section 7 collects customer letter templates with bracketed placeholders such as [CLAIM #], [AMOUNT] and [EXCL-CODE]. Section 8 covers regulatory and timeline requirements. The role limits belong to the fictional Acme and describe no actual insurer's practice.